The roadmap-update skill of Anthropic's Product Management plugin suggests allocating capacity as 70% planned features, 20% technical health and 10% unplanned work for most product teams, and names four contexts that change those ratios. A new product gets more feature work and less tech debt work. A mature product gets more investment in tech debt and reliability. A team in a post-incident period does more reliability work and fewer features. Rapid growth calls for more scalability and performance work.